A contractor named Devin looks after three codebases. One is an old tool written for Lua 5.1, another targets Lua 5.4, and the third runs on LuaJIT. Before adding a language plugin to Claude Code, he wants to know whether a single one will cover all three or whether the oldest project will be left out.

The Lua LSP plugin, which connects the Lua Language Server to Claude Code, covers every one of them. According to its Claude marketplace listing, it supports Lua 5.1 through 5.5 and LuaJIT. Version 5.1 is the bottom of that range, 5.4 falls inside it, and LuaJIT is named separately. Devin can check any future project the same way: if it uses a Lua version from 5.1 to 5.5, or LuaJIT, it is within what Lua LSP lists as supported.